**Q: I'm new to Claude Code and my team uses an LLM gateway. How can I choose the gateway's models from the `/model` menu?**

Turn on gateway model discovery, which has Claude Code ask the gateway (your organization's proxy to the model provider) for its model list at startup. Set `CLAUDE_CODE_ENABLE_GATEWAY_MODEL_DISCOVERY=1` in your shell.

If you'd like the setting saved, add it to the `env` block of `~/.claude/settings.json` instead:

```json
{
  "env": {
    "CLAUDE_CODE_ENABLE_GATEWAY_MODEL_DISCOVERY": "1"
  }
}
```

The `/model` picker then gains the gateway's model IDs that contain `claude` or `anthropic`, provided no `modelPicker` lineup has replaced the built-in options.